Two sisters run separate side projects on the Claude API: one a knitting-pattern explainer, the other a menu translator for her three-person company. Each links a Claude Console organization to her Claude plan and wonders what level of limits the link guarantees.

The answer is a minimum usage tier. Linking an organization to an eligible Max, Ultra, or Team plan moves it up to at least the Start tier. If its monthly credits are over $200 USD, it moves up to at least the Build tier.

The knitter has Ultra, whose credit is exactly $200 USD. That isn't over the line, so her guaranteed minimum is Start. The menu translator's Team plan has two Premium seats at $100 USD each and one Standard seat at $20 USD, which pool to $220 USD a month. That organization reaches at least Build.